Someone writing a command-line tool in Ruby that drafts commit messages wants the draft to show up in the terminal word by word. His first plan is to loop over every low-level event coming back from Claude and pick out the ones that carry words.

The Claude API Ruby SDK already offers a helper for this. The stream object returned by `client.messages.stream` has a `text` helper, and iterating over it yields the text as it arrives. One line is enough to print it:

```ruby
stream = client.messages.stream(
  model: :"claude-opus-5-6",
  max_tokens: 64000,
  messages: [{ role: "user", content: "Write a commit message for a typo fix" }]
)

stream.text.each { |text| print(text) }
```

Each run of the block receives the next piece of text. Order matters if the tool also needs the complete message: `stream.text` has to come before `stream.accumulated_message`, since a consumed stream yields no text.